Sam maintains a deployment plugin for a telecom's field-tools team and keeps getting bug reports about problems he fixed weeks ago. Several developers had switched off automatic updates for the company's plugin catalog in Claude Code's `/plugin` menu.

An administrator can decide this for the whole fleet by setting `autoUpdate` on the marketplace's `extraKnownMarketplaces` entry in managed settings:

```json
{
  "extraKnownMarketplaces": {
    "your-marketplace": {
      "source": { "source": "github", "repo": "your-org/your-marketplace" },
      "autoUpdate": true
    }
  }
}
```

With `true`, auto-update is on for that marketplace and runs in the background after startup, and `false` turns it off for everyone. Once the managed entry sets the field to either value, Claude Code refuses a user's `/plugin` toggle with an error that starts `Auto-update for '<name>' is set by`. If the entry leaves `autoUpdate` unset, as Sam's did, each user's toggle persists.